# Decision guide: can the Activity Feed answer your Claude Tag question?

Activity Feed events tell you that a Claude Tag change happened, but they don't always hold the content of the change. Use this guide to choose between reading an event and looking at the current object. The Claude Tag API is in beta for Claude Enterprise organizations, and changes are recorded only while the Compliance API is on.

**Did instructions change?** The feed answers this. Look for `system_prompt_addendum` in `updated_fields`: in `ccr_agent_updated` it refers to a Slack channel's or workspace's `instructions`, and in `ccr_agent_proxy_profile_updated` to a Bundle's.

**What do the Bundle's instructions say now?** The feed can't tell you, because the Bundle event omits the text.

**Which plugins were added or removed?** That depends on the event. A plugin change puts `plugin_ids` in the Bundle event's `updated_fields`, and `plugin_ids_added` and `plugin_ids_removed` each name up to 100 plugins. An event lacking a `plugin_ids_incomplete` value names none of them, and a `true` value means some might be left out. Read the Bundle's plugin list for its current contents.

**What is the path pattern or path prefix?** No credential event or rule event contains that text, nor any secret. Read the domain entry or the credential instead. A read-only credential's paths appear only in claude.ai.

**Which hosts or methods changed on a credential or domain entry?** First check your encryption setup. If your organization uses a customer-managed encryption key, or couldn't be checked for one, fields such as `hosts`, `methods` and `updated_fields` come back empty regardless of the change. The IDs remain, so use them to find the object and read it.